**Showing Claude a solved picture first**

Claude can be given a reference point for a visual task before it sees the image that matters. A developer sends two pictures in one Claude API message: the first comes with its true count written out, and the second, the target, comes with the question. Because exactly one worked example precedes the real request, the technique is called a one-shot example.